A newsletter tool generates one approval link per publisher at signup and saves it for later. Publishers who click the next day can't approve with it, and a second click doesn't work either.

The tool uses Linked billing, in beta on the Claude API, where the link depends on a `request_uri` returned by the pushed authorization request to `auth.claude.com`. That value works once and expires after 10 minutes, so a saved link can't be reused. The back end should send a new pushed authorization request for each click, then redirect the browser to `https://auth.claude.com/oauth/authorize` with `client_id` and `request_uri` as query parameters. In Python, where `response` is the pushed request's response:

```python
from urllib.parse import urlencode

query = {"client_id": CLIENT_ID, "request_uri": response.json()["request_uri"]}
approval_url = f"https://auth.claude.com/oauth/authorize?{urlencode(query)}"
```

`CLIENT_ID` is the app's client ID from its page in the Claude Console.